**Transcript storage in Claude Managed Agents depends on the operator**

Transcript storage, meaning the keeping of a session's history, falls to whoever runs Claude Managed Agents. In self-hosted Managed Agents, where you run the server, its database, and the sandboxes, you store each transcript yourself. The conversation still leaves the server inside model calls to your inference provider, the service that answers those calls. Where Anthropic runs Managed Agents, Anthropic stores the transcripts until you delete them, and a legacy zero data retention (Legacy ZDR) arrangement doesn't cover them.